**Read, write and admin forms for Zoom's video scopes**

Not every video permission among Zoom's classic OAuth scopes comes in both read and write. Files have write alone (`video_mgmt_file`) and videos have read alone (`video_mgmt_videos`), while channels (`video_mgmt_channels`) and playlists (`video_mgmt_playlists`) have both. Adding the `:admin` suffix, as in `video_mgmt_playlists:read:admin`, gives a variant with an identical API list. The Zoom plugin in Anthropic's `knowledge-work-plugins` repository groups these four families in its classic scopes reference under the heading Zoom Video Management.